A surfboard maker's deploy script prints its environment to the build log for debugging. Among the printed values are the token and the private key used by Claude's link to the internal order server. The developer asks how bad this combination is.

For an MCP tunnel on Claude Platform (research preview), which connects a workspace to private Model Context Protocol (MCP) servers, it is the dangerous pair. An attacker who obtains the tunnel token **and** one of the organization's TLS private keys could impersonate the proxy, the component inside the company's network that terminates inner TLS, and read MCP request payloads.

Both values should be treated as high-value secrets. Under the shared responsibility model, securing tunnel tokens and TLS private keys belongs to the organization, not to Anthropic. The surfboard maker is also responsible for notifying Anthropic if it suspects a breach.